**Q: What does the `screenshot` action in the Claude Messages API browser toolset capture, and what options can I pass?**

It captures the current browser viewport. The input type, `BrowserScreenshotInput`, has a single field: `tab_id`, an optional string or null. Since that field is optional, an empty input object is enough:

```json
{}
```

No region field exists on `screenshot`. For a closer look at part of the viewport, the toolset provides the `zoom` action, which takes a `region` and returns a cropped, scaled-up screenshot.

A full-viewport screenshot also shares its frame with coordinate targets. The `x` and `y` values in a `BrowserCoordinateTarget` are viewport pixels in that same frame. The call arrives as a `BrowserScreenshotToolUseBlock` with `name: "screenshot"` and `toolset_name: "browser"`.